**Decision guide: when to call Set Up Slack Channel in the Claude Tag API**

Set Up Slack Channel is the endpoint of the Claude Tag API (a beta for Claude Enterprise organizations) that makes Claude Tag hold a settings record for a Slack channel. It needs the workspace ID and channel ID that Slack assigned.

**A teammate is about to add Claude to the channel in Slack.** A call isn't needed just to create the record. Claude's first use sets a channel up, and adding Claude in Slack is the usual way that happens. A person can also set the channel up in claude.ai. The endpoint is the third route and the one that code controls.

**You don't know whether the channel is already set up.** Calling it is still valid. For an existing channel, the response is that channel with your submitted settings applied and all other settings left as they were.

**You need to distinguish new setups from existing ones.** The status code can't do it, since both cases return `200`. Look the channel up first with List Slack Channels, sending the required `slack_workspace_id` together with `slack_channel_id`. In Java these filters are `slackWorkspaceId` and `slackChannelId`, in PHP `slackWorkspaceID` and `slackChannelID`, and in C# and Go `SlackWorkspaceID` and `SlackChannelID`.

**The workspace is yours but has no record.** Your first Set Up Slack Channel request for a channel in it sets up the workspace too. The only alternative trigger is Claude's first use in that workspace, because no other endpoint sets one up. Bear in mind that the API offers no endpoint to remove a workspace afterward. Once the record exists, List Slack Workspaces filtered by `slack_workspace_id` finds it.